Sometimes a Rust program needs to inspect the response headers or the status of a Claude API call, as well as the message. The beta Anthropic Rust SDK exposes all three when one extra method is chained before `.await`:

```rust
let response = client.messages().create(params).with_response().await?;
println!("{:?}", response.headers());
println!("{}", response.status());
println!("{}", response.into_body().text());
```

The first print shows the headers, the second shows the status, and the third takes the body and shows its text. That extra method is `with_response()`.